A platform engineer at a logistics firm is starting a fresh service that manages MCP tunnels for his team. An old snippet in a chat thread points him to `POST /v1/organizations/tunnels/{tunnel_id}/reveal_token`, and he is about to paste it in.

That Admin API endpoint, which returns a tunnel's connection token, is deprecated. It has been superseded by `/v1/tunnels` on the Claude API and will be removed after a migration window, so code written against it today would need rewriting.

Because his integration is new, he should target `/v1/tunnels` from the first commit. Two things go with it: the beta header `anthropic-beta: mcp-tunnels-2026-06-22`, and a WIF token that carries the `workspace:manage_tunnels` scope. The older pairing of `mcp-tunnels-2026-05-19` and `org:manage_tunnels` is for existing integrations during the migration window.